**Windows that close during a restore**

Several tasks in a database restore of self-hosted Claude Managed Agents have a deadline set by a later step. Ordering the work by those deadlines prevents most avoidable damage.

**Before starting at all.** Deployments with workload authorization grants should read the rollback rules for grants first, since the restore can remove the grants' credentials. This is also the time to consider pauses. Any agent pause applied after the backup, whether or not it came from risk detection, is lifted by the restore. Unless you are sure that no agent was paused and no sandbox was force-stopped since the backup, begin with the "Keep a pause through a database restore" procedure, which returns you to the restore steps.

**While the new release is still running.** Download the Files API outputs you need. Those written after the backup are lost.

**Before loading the backup.** Stop your clients and the workers you started yourself. The load goes into a separate database with the `_restored` suffix, which shields the current database from a failed attempt.

**Right after creating the second database.** Any PostgreSQL role can connect to a new database and read its live session text. If the current database restricts `CONNECT` or has default privileges, apply the same settings now.

**Until the databases are swapped.** On Docker Compose you can still return to the new release. In the old Compose directory, run:

```bash
docker compose down
```

Then, in the new Compose directory, run:

```bash
docker compose up --build -d
```